Anthropic's 2026 Agentic Coding Trends Report opens with a foreword titled "From assistance to collaboration." The foreword looks back at 2025 and describes it as the year in which coding agents, meaning AI systems that carry out programming work, changed status. By Anthropic's account, they moved from experimental tools to production systems, and those systems shipped real features to real customers.